**Q: Doesn't Claude have to read my whole skill file just to work out whether it's relevant? My instructions are getting long.**

No. Skills use a progressive disclosure system, meaning content is read in levels as it's needed.

The first level is the metadata in skill.md, the core file of a skill, including the required `name` and `description` fields. It gives Claude just enough information to know when the skill should be used, without loading all of the content. The second level is the markdown body of skill.md, which Claude accesses if needed after reading the metadata.

This means the statement of what your skill does and when to use it belongs in the `description`, since Claude uses that field to decide when to invoke the skill.